Priya leads a small backend team that already runs its model workloads through Amazon's cloud. She wanted to know whether a conference had covered getting an AI coding assistant running in that setup and making it follow the way her team writes code.

One session at Code with Claude in San Francisco matched her question: "From Code to Orchestration: Building with Claude in Amazon Bedrock." Its description set out three steps for a 45-minute slot. Attendees would first stand up Claude Code in Amazon Bedrock. Next they would teach it their team's conventions using CLAUDE.md. Last, they would turn their everyday workflows into reusable agent skills.

For Priya, the middle step was the relevant one, since CLAUDE.md was named as the place where a team's conventions get passed to Claude Code.